**Total cost divided by total tokens gives me one blended number for our Claude usage, which isn't useful. How finely should I slice it?**

Slice both Usage and Cost Analytics API reads by the dimensions that affect price. Always group `GET /v1/organizations/analytics/cost` and `GET /v1/organizations/analytics/usage` by `model` and `service_tier`:

```
group_by[]=model
group_by[]=service_tier
```

Add `context_window`, `speed` and `inference_geo` to both reads wherever prices differ along those dimensions. Keeping the groupings the same on both sides lets each cost row pair with its usage row. On `/cost` alone, also group by `token_type`, whose values are the names of the matching `/usage` fields. Leave the `priority` rows out of the division, since their token cost reads zero.